Code that parses an agent's reply, forwards it or acts on it needs the whole text. In Claude Managed Agents (beta), the string built up from live-preview `event_delta` fragments does not qualify: the server can drop those fragments when it is under load, leaving the string cut short. Use that string only for showing progress on screen. The full reply comes in the event sent once the model request has finished, and shedding does not affect it. That event is the buffered `agent.message`.